**`~/.claude/skills/`: the personal skills folder in Claude Code**

`~/.claude/skills/` holds personal Claude Code skills, which are available across all your projects on the machine, though not in Cowork or cloud sessions. Each skill gets its own directory containing a `SKILL.md` file. For a skill called `summarize-changes`, create the directory first:

```bash
mkdir -p ~/.claude/skills/summarize-changes
```

Then save the skill's frontmatter and instructions as `~/.claude/skills/summarize-changes/SKILL.md`.